A landscaping-software company wants a counter of new Claude conversations per project. Its developer has guessed at field names twice and matched nothing.

The Compliance API Activity Feed (`GET /v1/compliance/activities`) marks a chat's creation with `"type": "claude_chat_created"`, and `claude_chat_id` identifies the chat. An example record:

```json
{
  "id": "activity_01DeFgHjKmNpQrStUvWxYzAb",
  "created_at": "2026-04-10T08:09:10Z",
  "organization_id": "org_01Wv6QeBcDfGhJkLmNpQrSt8",
  "organization_uuid": "abcdef01-2345-6789-abcd-ef0123456789",
  "actor": {
    "type": "user_actor",
    "email_address": "user@example.com",
    "user_id": "user_01TuVwXyZaBcDeFgH2JkLmN4",
    "ip_address": "192.0.2.34",
    "user_agent": "Mozilla/5.0..."
  },
  "type": "claude_chat_created",
  "claude_chat_id": "claude_chat_01CdEfGhJkMnPqRsTuVwXyZa",
  "claude_project_id": "claude_proj_01KGp4eZNug9ri4kE35RSppq"
}
```

The counter can match on the top-level `type` and group by `claude_project_id`, which this example carries. The `id` starting with `activity_` names the event, not the chat. Time comes from `created_at`, the organization appears as both `organization_id` and `organization_uuid`, and the `user_actor` supplies email address, user ID, IP address, and user agent.